**The Monitoring connection for Claude Tag**

The Monitoring connection links a Slack channel to a tool such as Datadog, Sentry or PagerDuty, and Claude Tag uses it to read dashboards and alert state. It is required for watching monitors and alerts, whether the task is a scheduled dashboard check, the investigation of a single alert, or a standing watch for changes. If the channel lacks this connection, an admin can add it.